**Q: I read through every file of a Claude Code plugin last month before installing it. So what's on my disk is still what I reviewed, correct?**

Not necessarily. It depends on the auto-update setting of the marketplace, meaning the catalog you installed the plugin from. When auto-update is on for that marketplace, Claude Code updates the plugin in the background, and the files you reviewed can change on disk. Auto-update can be turned on or off per marketplace. To see what the installed copy contains now, run this in your shell:

```
claude plugin details <plugin name>
```

It prints a `Component inventory` listing the plugin's skills and commands, agents, hooks, and MCP and LSP servers.